**After-action notes: a smoke test that passed on the wrong route**

*What happened.* An engineer tested Claude Models on Google Cloud (Anthropic managed) from a terminal with the `ant` CLI. The command returned a response. On a colleague's machine, the same command ended in an authentication error. Both machines had exported `ANTHROPIC_GOOGLE_CLOUD_PROJECT` and `ANTHROPIC_GOOGLE_CLOUD_WORKSPACE_ID`.

*First suspicion.* The team thought that the machines pointed at different Google Cloud projects. Each person checked the project that gcloud was using:

```bash
gcloud config get-value project
```

The output matched.

*Cause.* Both machines ran an `ant` version without support for Claude Models on Google Cloud (Anthropic managed). Such a version disregards the `ANTHROPIC_GOOGLE_CLOUD_*` variables and then does one of two things. Where another credential is set up, it sends the request to the Claude API with that credential, which explains the apparent success. The other outcome is an authentication error, which is what the colleague saw.

*Changes.* Everyone now installs or updates `ant` to the latest version before using it instead of an SDK. The team also added a check that uses the SDK client `AnthropicGoogleCloud`, which is in beta. That client resolves Google credentials and builds the base URL out of the project, location, and workspace ID. The Python test job and the TypeScript test job install it with these commands, respectively:

```bash
pip install -U "anthropic[google_cloud]"
npm install @anthropic-ai/google-cloud-sdk
```